"CUDA out of memory" in scvi-tools means the model or batch does not fit in GPU memory. The troubleshooting guide of the scvi-tools skill in Anthropic's bio-research plugin lists five fixes to try in order, from a smaller batch size (the default is 128) to training on the CPU.

```python
# 1. Reduce batch size
model.train(batch_size=64)

# 2. Use smaller model architecture
model = scvi.model.SCVI(adata, n_latent=10, n_layers=1)

# 3. Subset to fewer genes
sc.pp.highly_variable_genes(adata, n_top_genes=1500)
adata = adata[:, adata.var['highly_variable']].copy()

# 4. Clear GPU cache between models
import torch
torch.cuda.empty_cache()

# 5. Use CPU if GPU is too small
model.train(accelerator="cpu")
```